**Total profits as a patent remedy**

An infringer of a design patent can owe its total profits, a measure distinct from the reasonable royalty or lost profits associated with utility patents. The profits are those on the "article of manufacture," and that article may be a component or the entire product, per *Samsung Electronics Co. v. Apple Inc.*, 580 U.S. 53 (2016). The statute is 35 U.S.C. §289. Calculating the figure is treated as specialist work, so `/ip-legal:infringement-triage` in Anthropic's claude-for-legal repository has Claude raise the issue and produce no number.